After every inspection round, a reliability engineer at a factory ends up with folders of equipment photos in one place and sensor logs in another. She suspects that warning signs are hiding between the two, but she cannot compare them all by hand.

IFS Nexus Black's Resolve, an AI assistant built on Claude, addresses this gap. Resolve uses Claude's multimodal capabilities, meaning the ability to work with images as well as text, to analyze thousands of equipment images. It also correlates sensor readings and connects patterns across visual inspections and operational data. The purpose, as Anthropic's customer story on IFS Nexus Black describes it, is to catch problems before they become failures. For the engineer, that means what the inspections show and what the operational data records are examined together, which is the comparison she lacked time to make.